**Refreshing a Zoom app after a breakout room move**

After a user moves from one breakout room to another, a Zoom app should re-fetch the meeting UUID and its state so that both match the room the user is now in. The Zoom Apps SDK signals that move with an event, and the re-fetch belongs in that event's handler. Its name is `onBreakoutRoomChange`, and it needs an entry in the `capabilities` array passed to `zoomSdk.config()`.

```javascript
zoomSdk.addEventListener('onBreakoutRoomChange', (event) => {
  // Re-fetch meeting UUID and state for new room
});
```